A new signing secret for an existing webhook on Claude Platform on AWS comes from `POST /v1/webhooks/{id}/regenerate_signing_secret`. The request changes the webhook, yet AWS IAM does not check it against `UpdateWebhook` or any other action caught by `aws-external-anthropic:Create*`, `Update*` or `Delete*`. A team that denies just those three patterns has left this route open. The permission that governs it is `aws-external-anthropic:RotateWebhookSecret`.